**Q: After I started tagging calls with `client.with_options(open_telemetry={"conversation_id": "conv_42"})`, those calls lost the tracing settings I gave my Anthropic Python client. Bug?**

That is how the override is designed. In the Anthropic Python SDK, `with_options()` returns a copy of the client and replaces the whole `open_telemetry` option. It does not merge your dict with the existing one. A dict holding only `conversation_id` therefore drops settings such as `tracer_provider` and `traces` on the copy.

The fix is to build the new value from the current one:

```python
tagged = client.with_options(
    open_telemetry={**client.open_telemetry, "conversation_id": "conv_42"}
)
```

Unpacking `client.open_telemetry` first carries the existing OpenTelemetry settings over, and the `conversation_id` key is then added on top of them.